Single-cell analysis pipelines can be launched, monitored and managed directly through a conversation with Claude, according to one entry in the Claude plugin marketplace. A user who wants to start such a pipeline or check on it does so by talking to Claude, which interacts with the 10x Genomics Cloud platform. The extension that provides this is listed under the name 10x Genomics Cloud.